Monday brings two new hires to Rashid's bakery, and he has no onboarding paperwork ready for them to sign. Writing it from a blank page would take time he does not have. The listing for Jotform Sign, a plugin in the Claude marketplace, presents the tool as suited to this kind of job: creating contracts, onboarding paperwork, consent forms and other documents that require signatures "without starting from scratch." The listing also says that contracts, agreements, forms and approval documents can be created in minutes, which is its own claim about speed. Rashid would describe the paperwork he needs in a plain prompt inside Claude, and Jotform Sign would generate a signable document that he can then customize through conversation.